"If we bring our own key, does it lock the entire bucket?" The question comes up at a design review for a warehouse-training app that serves Claude to retailers from Google Cloud.

It doesn't. With Enterprise Frontier Safeguards (EFS, in beta), the bucket holds records (encrypted copies of prompts and responses), Safety Cases, and readable text copies of flagged prompts and responses. A customer-managed encryption key (CMEK) covers only the records. Safety Cases and the readable copies rely on the bucket's own encryption.

The key is optional. What it gives the team is the ability to cut off access to the encrypted records by disabling it. Doing so also stops end customers' requests, so the retailers' trainees would lose Claude as well. A team that doesn't want that control creates no key and leaves the CMEK settings out when saving its buckets.